**What each Compliance API rate-limit header holds**

The standard rate-limit headers come back on Claude Compliance API responses once the API key authenticates:

- `anthropic-ratelimit-requests-limit`: the per-minute request budget.
- `anthropic-ratelimit-requests-remaining`: what is left in the current window.
- `anthropic-ratelimit-requests-reset`: when the window resets and the full budget is restored.

They let a client throttle proactively instead of waiting for a 429. Two kinds of request can report their own limit in these headers rather than the shared budget: Security posture, and the remote session list called with `order_by=updated_at`.